Grace administers developer laptops at a logistics firm. She wants Claude Code to accept plugin catalogs from any repository on the internal git server without listing each one.

A `hostPattern` entry fits. It is a regular expression that Claude Code tests against a marketplace source before fetching from it, and it covers `github`, `git`, and `url` sources by host. Its counterpart, `pathPattern`, is also a regular expression and covers `file` and `directory` sources by `path`.

```json
{
  "strictKnownMarketplaces": [
    { "source": "hostPattern", "hostPattern": "^git\\.example\\.com$" }
  ]
}
```

Four values work only in the two policy lists, the allowlist `strictKnownMarketplaces` and the blocklist `blockedMarketplaces`: `hostPattern`, `pathPattern`, `skills-dir`, and the `owner/*` form of `repo`. They don't register a marketplace. Grace should add `{"source": "skills-dir"}` to this allowlist if skills-directory plugins need to keep loading.